**Q:** What does `no_list_in_force` mean? It's the last word of the `[SSH] Whether conversations on <host> may be resumed here:` line in `main.log` on a device where Claude Desktop refuses to resume sessions on our macOS SSH host.

**A:** The host has no provider list in force. On a Linux or macOS host, that result has two possible causes. One is that the host's managed settings have neither `"parentSettingsBehavior": "merge"` nor an `allowedProviders` list. The other is a launcher, which Claude Code is started through, that doesn't pass on every option. Check the managed settings for those two items, and if the host has a launcher, check whether it forwards all options.